An image, audio clip or video produced by AI should not be posted in the Model Context Protocol (MCP) project, even with a note saying that AI made it. Other kinds of AI-generated multimedia fall under the same restriction, since those three formats are only examples. Whoever posts such content risks being banned, possibly for good, from the `modelcontextprotocol` organization and its community spaces. The MCP AI Contribution Policy counts this among the four uses it prohibits regardless of disclosure.